**Undocumented judgment: Tribe AI's view of enterprise knowledge**

Knowledge in a company can be written down, or it can exist only in the experience of the people who work there. Leaders of Tribe AI, a builder of AI products for large enterprises, discussed the unwritten kind in Anthropic's case study on the company.

CEO Jaclyn Rice Nelson said that in many enterprises the knowledge and judgment are not documented. The request is therefore not "Hey Claude, go connect to my Google Drive." As she put it, the request is "Hey Claude, we need to capture what's in people's heads."

Her example was one of the largest privately held companies in America, where a deeply codified set of operating principles governs decisions. A full team of coaches pushes employees there to think bigger and take calculated swings. Tribe codified that judgment, which had been coached one person at a time, in a public Socratic coaching app. At the time of the interview, Nelson said, Tribe was using Claude to bring the same judgment into daily work for every employee.

Tribe had met a similar problem internally as it scaled. CTO Pooja Brown described the challenge of getting context to the right person without more meetings or handoffs. The company's answer was a shared knowledge system, "essentially a Git-based brain," which records engineers' decisions so that new project members can plug in and know their tasks by the third day.

Brown also located the human role in judgment. Architecture debates such as monolith versus microservices, she said, "have become Claude's problem." What she sees as remaining is human judgment, human experience and an understanding of the real problem being solved.